Library-side algorithm settings, such as `id_token_signed_response_alg` in `openid-client` v5 and NextAuth.js v4, a Spring Security resolver, or the WorkOS **ID token signing algorithm** option, control acceptance only. They decide which Sign in with Claude (beta) ID tokens the library or service lets through. None of them alters the signature Anthropic applies. That changes only when the app's **ID token signing algorithm** is switched in the Claude Console.